**How HubSpot's engineers came to choose Claude Code**

HubSpot's engineering problem, as told in its Claude Platform case study, began with scale. The company's codebase is distributed, with thousands of services interacting with each other daily. Whenever a team had to carry out a large-scale migration or understand unfamiliar code, the learning curve slowed the work. Engineers were also spending significant hours on migrations and maintenance, tasks that were necessary but did not directly add customer value.

HubSpot evaluated multiple AI tools and identified Claude as one of the preferred solutions in its AI tech stack. For engineering, the deciding factor was Claude Code's support for the Model Context Protocol (MCP), because it allowed the team to connect Claude directly to HubSpot's existing services and internal systems. Francesco Signoretti, Engineering Lead on HubSpot's Developer Experience AI team, recalled: "When Claude Code came out with Model Context Protocol (MCP) first-class citizen support, we were excited to give it a go." In his judgment it "did a superior job compared to some of the other tools we were developing or trying" on the real problems that HubSpot staff faced day to day.

The team also tested the question with internal benchmarks, built as a battery of engineering tasks drawn from real HubSpot work. In those tests, HubSpot found, Claude consistently required the least human intervention to reach finished solutions.

Signoretti singled out one difference between model versions. He said he had seen Claude Sonnet 4.5 ask for four pieces of information at the same time, while Claude Sonnet 4 was more sequential in how it asked. By his account, that change let HubSpot speed up its development process even further.